**Q: We put `allowedAdminConsoleOrgUUIDs` in managed settings, so I assumed developers couldn't switch Claude Code over to a personal Claude account. Am I covered?**

You aren't. `allowedAdminConsoleOrgUUIDs` doesn't limit a developer signing in with their own Claude account; `forceLoginOrgUUID` in the computer's managed settings does. When a developer signs in to Claude Code in the terminal with their own account, Claude Code ends the organization sign-in and removes the stored copy of your Enterprise Admin Console settings. Requiring the organization sign-in doesn't close this gap either: on a computer that requires it, a claude.ai login still starts sessions on the Anthropic API, without your settings. Even `forceLoginOrgUUID` is a limit rather than a security boundary, because its check runs on the developer's computer.